On his first week as IT administrator at a game studio, Tomasz inherits the company's Claude Code setup with no handover notes. Before touching anything, he wants to know two things: which way the organization's centrally set rules are currently arranged, and in what sequence the member groups are lined up.

One read call in the Claude API answers both questions. The beta endpoint is named Get Claude Code Managed Settings Configuration:

```
GET /v1/organizations/claude_code/managed_settings/configuration
```

It retrieves the organization's Claude Code managed settings mode together with its RBAC Group order. An RBAC Group is a group that members of the organization belong to and that can have its own Claude Code managed settings. The path has no group ID in it, because the mode and the order describe the whole organization. Changing either value is a separate operation, a POST to the same path.